**The `source` field in Claude Code PreModelSwitch input**

`source` is a string in the input of a PreModelSwitch hook, the Claude Code hook (v2.1.251 or later) that runs before a requested model switch takes effect. It identifies where the request originated and has three possible values:

- `"command"`: a request such as `/model <name>`, the Model setting in `/config`, or turning on fast mode
- `"picker"`: a model picker
- `"sdk"`: a `set_model` request, or a model change inside an `apply_flag_settings` request, sent by an Agent SDK host or Remote Control